# Decision guide: classifying a model update and judging whether it matters

The model-update skill, part of the earnings-reviewer plugin in Anthropic's anthropics/financial-services repository, asks Claude to make a classification at the start of an update and a judgment near the end.

**Does the skill apply?** It is meant for use after earnings, after guidance updates, or when assumptions need refreshing. Its trigger phrases are "plug earnings", "new guidance", "revise estimates", "refresh estimates", "update model" and "update numbers for [company]".

**Which kind of trigger is this?** Step 1 sorts the cause into one of five types.

| What happened | Trigger type |
|---|---|
| New quarterly actuals are ready to plug in | Earnings release |
| The company updated its forward outlook | Guidance change |
| The analyst is changing assumptions based on new data | Estimate revision |
| Interest rates, FX or commodity prices changed | Macro update |
| M&A, restructuring, a new product or a management change occurred | Event-driven |

**Is it thesis-changing or noise?** Step 5, Summary & Action, requires that verdict in the estimate change summary, a single paragraph covering what changed, why, and what it means for the stock. If the quarter was noisy, Claude is told to separate signal from noise in the estimate changes.

**Should the rating or target move?** The same step asks whether to maintain or change the rating. If the price target changes, the new one is given with its methodology. Upside or downside to the current price is also stated.

**How do the new numbers compare with others?** After updating, Claude checks consensus to see where the revised estimates sit against the Street. It also tracks estimate revision history, which the skill says shows analytical progression.